**Failure classes in eval results**

A failure class is a label recorded for each attempt when evaluating a Claude-powered app. There are four: refusal, harness-or-serving error, timeout, and genuine failure. The labels matter because a safety refusal is not a capability failure, and an attempt killed by the harness is neither of those. With classes recorded, refusal-zeros (zero scores caused by refusals) are reported separately from capability-zeros and are not averaged in with them.